A food truck operator is halfway through his monthly review when a pile of unsorted entries turns up. Lunch service starts in an hour, and he wants to know whether he must fix them all before going on.

The month-end-prep skill in Anthropic's small-business plugin tells Claude to present the count, in a form such as "14 transactions need attention," and to list the items for him to resolve in his accounting ledger before proceeding. These are the transactions that the ledger's own signal marks, such as uncategorized lines in QuickBooks. Claude is told not to advance while items remain open, with one exception: the user explicitly says "skip for now." He can resolve the items in the ledger, or give that explicit instruction so the checklist moves on to pulling payment processor settlements.